**Team note: who can unblock a Claude Approvals problem**

Claude Approvals runs as a check on GitHub pull requests and reports the approvals still needed. Different problems need different people, so this note sorts them by role.

**The author** handles Claude's comment that Approvals "did not run on this change" by following the comment's instructions. If the cause is a file moved into or out of the paths that the policy's rules cover, the author splits the move: one pull request adds the file under its new name, and a second removes the old one.

**Someone on the policy's `findings` list** helps when the check doesn't pass after a review thread is resolved by a person the list doesn't name. A listed person resolves the thread, or the author pushes a fix.

**A reviewer other than the author** is needed when Approvals passed and GitHub's merge box names a rule asking for a review. GitHub's branch rules require that review even though the policy doesn't.

**An Owner or Claude Ship admin** checks a missing check at the organization level: whether the organization qualifies, whether the Claude GitHub App is linked and can access the repository (**Organization settings > Git providers**), and whether the **Approvals** column and **Approve** row on **Organization settings > Claude Ship** show Approvals turned off.

**Someone who can bypass branch rules** merges the repair of a broken default-branch policy file, where the branch requires the check. Titles such as **Default branch policy file cannot be used** (root file) and **A policy file cannot be used** (a directory's file) call for a new pull request from a branch of the same repository, and its check fails too, in observe mode or enforced.